# Operations Checklist for a Running MCP Tunnel

MCP tunnels on Claude Platform are in research preview. This checklist is for whoever maintains the tunnel stack, which includes the proxy and cloudflared, after it is deployed.

**Continuously**

- [ ] Logs from the tunnel stack are monitored, with alerts on warnings, errors and unusual traffic patterns.
- [ ] Private keys and tunnel tokens are protected at rest under the organization's secrets-management practices.

**On a regular schedule**

- [ ] The server certificate has been rotated.
- [ ] The tunnel token has been rotated.
- [ ] New proxy releases are being tracked and images kept up to date, each one pinned by SHA-256 digest.

**When the MCP servers behind the tunnel change**

- [ ] `upstream.allowed_ips` lists the smallest CIDR ranges that still cover the MCP servers. This setting is the proxy's primary defense against server-side request forgery (SSRF), so a range wider than the servers need deserves correction.
- [ ] Every MCP server exposes only the tools and data that its purpose requires.
- [ ] The proxy and cloudflared can reach nothing beyond the destinations named in the MCP tunnel network requirements. NetworkPolicy enforces this on Kubernetes, and host firewall rules enforce it on Docker Compose.

**Outside the schedule**

- [ ] On any suspicion of compromise, the server certificate and tunnel token are rotated immediately, whatever date the regular rotation falls on.